**Q: We set up the On-Call Kit and haven't seen a morning summary. I think that's because it's off unless you turn it on?**

That's correct. In the `ONCALL.md` policy of Anthropic's On-Call Kit, the morning sitrep (situation report) is off by default, and a team can switch it on for weekdays at a time it sets.

When enabled, the sitrep reads `paging-log.md`, `lessons.md` and the open incident records. It posts nothing when there is genuinely nothing to report, so a silent morning is possible even after you turn it on.

The same policy also sets a weekly handoff, for which the team chooses the cadence (the template's example is Mondays 8am ET) and the channel it is posted to.